**Q: Can someone show me the minimal TypeScript for starting a Claude agent with two plugins loaded?**

With the TypeScript Agent SDK, import `query` from `@anthropic-ai/claude-agent-sdk`, put the plugins in the `plugins` array inside `options`, and read the messages with `for await`:

```typescript
import { query } from "@anthropic-ai/claude-agent-sdk";

for await (const message of query({
  prompt: "Hello",
  options: {
    plugins: [
      { type: "local", path: "./my-plugin" },
      { type: "local", path: "/absolute/path/to/another-plugin" }
    ]
  }
})) {
  // Plugin commands, agents, and other features are now available
}
```

Each entry needs a `type` of `"local"` and a `path` to the plugin's directory. The first path here is relative and the second is absolute. Both forms are valid, and a relative one is resolved against the `cwd` option.